**Activity, spend and audit: three kinds of organizational data from Anthropic**

Organizational data about Claude falls into categories that are served by separate APIs, and knowing the category of a question is usually enough to find the right one.

Product analytics describes how people use a Claude product. For an organization on the Claude Platform, the Claude Code Analytics API fills this role for Claude Code. It follows sessions, code changes and tool usage, reporting daily metrics for each user: sessions, lines of code, commits, pull requests, tool acceptance, and estimated cost by model. The API is part of the Admin API, and requests authenticate with a Console Admin API key, which begins with `sk-ant-admin01-` and is created by an organization admin on the Admin keys page of the Claude Console.

Consumption data describes what an organization used and what it cost. The Usage and Cost Analytics API reports token usage and costs, and it serves both Claude Console and Claude Enterprise organizations. The boundary with product analytics is easy to blur, because the Claude Code Analytics API includes an estimated cost by model. That figure sits among daily per-user Claude Code productivity metrics. When the question concerns the organization's tokens and spend rather than how a product is being used, the Usage and Cost Analytics API is the one to choose.

Audit and compliance data forms a third category, supplied by the Compliance API. It comes with key types of its own, so access is a separate setup step, described at https://platform.claude.com/docs/en/manage-claude/compliance-api-access.

| Question | API |
| --- | --- |
| How many commits and pull requests did each developer make with Claude Code yesterday? | Claude Code Analytics API |
| How many tokens did the organization consume, and at what cost? | Usage and Cost Analytics API |
| Where does audit data come from? | Compliance API |